**Can Claude Managed Agents vet calls to my custom tool before my app acts on them?**

Yes, through a permission policy, the setting that governs how a tool's calls are approved. In Managed Agents (beta), give the custom tool this field and the server checks every call to it:

```json
"permission_policy": {"type": "auto"}
```

The Java and PHP SDKs spell the field `permissionPolicy`, and C# and Go use `PermissionPolicy`. Your code still has a part to play. A custom tool is executed by your application and never by Claude, so your handler must run only the calls that were allowed and skip the others.